**Who validates when there is no tool runner?**

The application does. If it drives the Claude API tool loop by hand and has `eager_input_streaming` turned on, nothing else confirms that the input fits the tool's schema. A schema mismatch gets the same treatment as unparseable JSON, so the tool is not run. The method varies by client:

- Raw SSE or cURL: parse the joined fragments strictly with `JSON.parse`, then validate the result.
- Python SDK: apply explicit type checks or a pydantic model.
- TypeScript SDK: call `schema.safeParse(block.input)`.